**How many languages does StudyFetch cover, and was going international a planned strategy?**

StudyFetch, the Claude-powered learning platform, supports learning in over 20 languages and reaches far beyond the US, according to Anthropic's case study on the company. CEO and co-founder Esan Durrani described the growth abroad as a response to demand from users. "Our global expansion happened organically," he said. The trigger was the volume of people asking for other languages: "When we saw thousands of requests for multiple language support, we knew we had to serve these students."